**Custom model missing from the picker or refused by `--model` in Claude Code**

You defined an entry with `ANTHROPIC_CUSTOM_MODEL_OPTION`, but it doesn't appear in `/model` and choosing it through `--model` is rejected. That is how Claude Code treats a custom ID that an active allowlist omits, so add the ID there. Look at its spelling as you do so: an ID with a model family name inside it, like `my-gateway/claude-opus-5-5`, is treated as a specific entry for the family and turns off that family's wildcard. Any versions that should remain selectable then need their own entries. The allowlist in question is the `availableModels` setting.